Two colleagues at an insurance company want different things from an office assistant. A claims analyst only needs somewhere to sit on Thursday, while a facilities lead has to work out how departments will share the building. They wonder whether one connection can serve them both.

The Robin (Workplace) integration, which links Claude to the Robin workplace platform, covers both areas. The first is desk booking, which includes finding, booking and changing desks. The second is workplace planning, which has two parts: stack planning, which shows how a building's desks divide across floors and departments, and scenario planning, which drafts seat assignments without touching the live floor plan.

The planning features carry a condition. They are for workplace teams that have Robin's planning permissions, so the facilities lead needs those permissions before using stack planning or scenario planning through Claude.